**The 100,000 threshold counts characters**

The offload threshold in Claude Managed Agents is the size above which a tool's output is moved to a sandbox file, leaving the agent with a truncated preview and the file path. Its value is 100,000, and its unit is characters. The figure of roughly 25,000 tokens is only an approximate equivalent, since tokens are not what gets measured. The threshold covers built-in agent tools, such as `bash` and `grep` in `agent_toolset_20260401`, as well as tools exposed by MCP (Model Context Protocol) servers.